`allowedWorkspaceFolders` in Claude Desktop needed fewer restarts from v20.12914.0 (2026-12-31). A folder that an administrator added worked without an app restart, unless it is read-only, is selected by default, or another changed setting needs a restart. Removing a folder still needs a restart. In the same release, `artifactsDesignEnabled` and `artifactsSlidesEnabled` set to `false` from a configuration server or the Enterprise Admin Console reached running apps without a restart.